**What does a blocked developer see in Claude Code?**

*If someone goes over their Claude apps gateway spend cap, can I tell them where to ask for more, or do they get a generic error?*

You can tell them. When the gateway blocks a request for exceeding a cap, Claude Code shows the gateway's own `429` message, including whatever you set in `admin.blocked_message`. The gateway appends your text to its message. On a gateway server running v2.1.319 or later, the result looks like this:

```text
spend limit reached · resets Dec 1 · request an increase at https://go.example.com/claude-limits
```

The date is the UTC date the cap resets. For a `"0"` cap, which a reset doesn't lift, the message has no date.